An IT director at a regional retail chain signed off on Claude chat some time ago. Now colleagues want the version that also handles full projects, and he asks whether the login setup and oversight tools he approved still apply.

For organizations that have already approved Claude chat, Anthropic says the unified Claude experience, which joins chat with Claude Cowork for Claude Enterprise, builds on the enterprise controls they already use. Those include single sign-on (SSO) and the Compliance API. On data handling, Anthropic's October 23, 2026 announcement states that it still encrypts data in transit and at rest, and that it doesn't use that data for model training by default. His review can start from the controls already in place and then turn to the new cloud sessions where agentic work runs.